Prose that is wordy, passive, or pitched at the wrong reader can be reworked in place in Microsoft Word. For a loose passage, ask Claude to "Tighten section 4 and drop the passive voice." For readers without a technical background, ask it to "Rewrite this for a non-technical audience." Anthropic files both prompts under general document editing for Claude for Word, an add-in generally available on Pro, Max, Team, and Enterprise plans. Turning on tracked changes mode makes every edit a revision to accept or reject.